**Q: We serve our Zoom embed under a subpath behind a reverse proxy. I was planning to route the signature endpoint through the same origin as the frontend. Is that the suggested setup?**

Yes. The Meeting SDK preflight runbook in the partner-built Zoom plugin, in Anthropic's knowledge-work-plugins repository, says the signature endpoint must be reachable from the frontend, and it recommends a same-origin proxy for that. The signature endpoint is the server route that supplies the Zoom Meeting SDK signature.

Because the deployment lives on a subpath, the runbook adds two checks: verify the fetch URLs the frontend uses, and verify the reverse proxy rewrites. Both belong to the runbook's step on routing and base path.